Before launch, an operations manager named Fatima fills in a vendor checklist for a scheduling product that her company sells. The product's agent is built on the Claude Agent SDK, and one row asks which agreement applies. She wonders whether the answer changes now that paying customers, and not only staff, will use it.

It does not change. Use of the Claude Agent SDK is governed by Anthropic's Commercial Terms of Service, found at https://www.anthropic.com/legal/commercial-terms. Those terms also apply when the SDK powers products and services that a company makes available to its own customers and end users. One exception belongs on her checklist: to the extent that a specific component or dependency is covered by a different license, as indicated in that component's LICENSE file, the Commercial Terms do not govern it.